**I'm confused. With two async tool calls going, one finished, but my app never displayed Claude's summary of it. All I got was an empty thinking block and a `wait` call. Where did the text go?**

Your code probably reads only `text` blocks, and Claude's words don't always arrive that way on the Claude API. On some Claude models, text written before a tool call can come back as a `thinking` block. The `wait` tool, which Claude calls to hold for results from running calls, counts as a tool call here. At the default `thinking.display` setting on those models, that block is empty.

That matches what you saw: Claude can report on one call and then use `wait` for the other, which makes the report text before a tool call. If users must see such reports, give Claude a tool that sends the user a message.